An online bookshop written in PHP has a support bot that can issue refunds, and the shop owner wants to block individual refunds before they happen. The bot uses the tool runner in the Claude API's PHP SDK, the beta helper that executes tool functions and loops until Claude stops calling tools.

The runner yields each assistant message before its tools run, so the code can take over that turn by pushing both Claude's message and its own results:

```php
$runner->pushMessages(
    ['role' => 'assistant', 'content' => $message->content],
    ['role' => 'user', 'content' => $toolResults]
);
```

The refund function is skipped only if `$toolResults` contains a `tool_result` for every call in `$message`. A message with two calls needs two results. Pushing the assistant turn alone does not block anything, and the tools still run. Gating inside the tool's run function is an alternative that works in every SDK.